Reaching both Jira and Confluence with a scoped Atlassian token from Claude Tag takes two path prefixes, `/ex/jira/<cloud-id>/` and `/ex/confluence/<cloud-id>/`, where the site's cloud ID is identical in each and typed in lowercase. The host they sit on, `api.atlassian.com`, is listed under **Allowed websites**. For authentication, the API token goes in **Password** and the email of Claude's dedicated Atlassian account goes in **Username**. Those two fields belong to the **Basic** credential type in the custom connector form.